Noor's shell script has to handle three cases: her own feature branch, a teammate's pull request, and a comparison against a base she names. She doesn't want three different tools.

One Claude Code subcommand covers them all. `claude ultrareview` runs ultrareview, the research-preview cloud code review, without an interactive session, and its argument selects the target:

```bash
claude ultrareview
claude ultrareview 1234
claude ultrareview origin/main
```

The first line reviews the diff between the current branch and the default branch. When no merge base exists, meaning the branch shares no history with the base or there is no base branch, it falls back to reviewing every tracked file in the repository, which requires a full clone. The second line reviews pull request 1234 on `github.com`. The third reviews her branch against `origin/main` as the base.